**Scheduled routines in per-user Claude Tag spend**

*Routines run on a schedule with nobody typing. Who is charged with them in the report?*

A Claude Tag scheduled routine's spend is attributed to the person who set the routine up. When a Claude Enterprise organization groups the Analytics API's beta cost endpoint (`/v1/organizations/analytics/cost`) by `claude_tag_user_id`, the routine's spend appears under its creator's Slack user ID. There is one exception: if the routine's creator can't be identified, the spend goes to the row where `claude_tag_user_id` is null, which collects spend with no attributable person. Attribution is a reporting matter, and channel work still bills to the organization's usage balance.